The write access list and the read-only list are the two GitHub repository lists held by each Claude Tag Bundle, the Claude Tag object that gives Claude repository access where it is attached in Slack. A repository on the write access list can also be read, since write access includes reading. One Bundle could place an app's repository on the first list and the documentation repository on the second. The Claude Tag API, in beta for Claude Enterprise organizations only, manages both lists.